**Worked example: machining data when a part has no current routing**

In the Claude for Manufacturing plugin, two skills turn to the profile's `### Machining data` section when a part has no current routing: `quote-build`, in its hours ladder, and `rfq-to-quote`, in its design step. The section is scoped to a site. An abridged example:

```markdown
### Machining data

| Machine class | Work centers | Cell | Setup hours | Tool change min | Basis |
|---|---|---|---|---|---|
| SAW | SAW-01 | CELL-A | 0.25 | - | measured |
| VMC-3AX | HAAS-VF4-02, HAAS-UMC-01 | CELL-B | 1.25 | 0.5 | assumed |

| Material | Tool class | SFM | Chip load ipt | Basis |
|---|---|---|---|---|
| 4140 | carbide end mill, roughing | 400 | 0.002 | assumed |

- **Fusion tool library:** not used
- **Variance flag threshold:** 15% - default, not plant-set
- **Stale interval:** 365 days
```

Start with the Basis column. Every setup and tool-change figure is either `measured` or `assumed`. The saw's 0.25 setup hours are measured, while the VMC-3AX figures are assumed. If the 0.5-minute tool change accounts for a variance, it is named as an assumed figure, which lets a gap such as 36% be traced to a guessed tool-change time. An estimator's ballpark always counts as `assumed`, however confidently it was typed.

Next comes cutting data. This plant uses the material table. A plant that keeps the data in Autodesk Fusion records `Fusion tool library: <name>` instead. With neither in place, hours derived in Fusion run on library defaults, and `quote-build` treats those hours as first-principles and labels them that way.

Finally, the threshold line shows that this plant deferred choosing its own variance flag threshold. Every flag raised on that 15% states that it is a default the plant did not set.